**Why are the estimated output tokens per summary so high?**

*Anthropic's cost estimate for summarizing sublease agreements lists thousands of output tokens for each summary. I read that as the length of the summary text alone. Is that right?*

Not quite, because the output figure in that estimate includes thinking tokens as well as the summary. With thinking counted, the estimate uses 6,200 output tokens per sublease summary on Claude Opus 5.5 and 3,100 on Claude Haiku 5.5.

Those counts drive the output costs for 1,000 summaries. At $20.00 USD per million output tokens, Claude Opus 5.5 comes to $124.00 USD. Claude Haiku 5.5, at its long-prompt output rate of $2.50 USD per million tokens (for prompts over 100,000 tokens), comes to $7.75 USD.